Last week Jamal clicked through a menu too quickly, and now Claude Code's `/copy` command grabs entire answers. He misses being asked which code block he wants, since he usually needs just one shell snippet.

Jamal most likely chose **Always copy full response** in the `/copy` picker. Selecting that option sets the global config key `copyFullResponse` to `true`, after which `/copy` takes the full response without showing the picker.

To reverse it, he opens `/config`, where the key carries a different label, **Skip the /copy picker**, and turns it off. He can also edit `~/.claude.json` directly:

```json
{
  "copyFullResponse": false
}
```

With `false`, the picker returns whenever a response contains code blocks or blockquotes.